**How does the Zoom plugin's Windows transcription example organize its code? What methods would I be calling?**

The example, in the partner-built Zoom plugin of Anthropic's knowledge-work-plugins repository, wraps Zoom Video SDK live transcription in a `TranscriptionManager` class whose constructor takes an `IZoomVideoSDK*`. Its header pulls in the SDK interface and namespace:

```cpp
#include "zoom_video_sdk_interface.h"

USING_ZOOM_VIDEO_SDK_NAMESPACE
```

For control, the class has `StartTranscription`, `StopTranscription` and `IsTranscribing`. Language settings go through `SetSpokenLanguage`, `SetTranslationLanguage` and `GetAvailableLanguages`. `SetMessageHandler` registers your own function for incoming captions. Four more methods are meant to be called from the SDK delegate's callbacks: `OnStatusChanged`, `OnMessageReceived`, `OnOriginalLanguageReceived` and `OnError`.